**`helm install` for cma-sandboxes**

The `cma-sandboxes` Helm chart from anthropics/anthropic-cli installs straight from an OCI registry. The command names the release `cma`, picks a chart version, targets the `cma` namespace and reads settings from a values file:

```sh
helm install cma oci://us-docker.pkg.dev/anthropic-public-registry/sandboxes/charts/cma-sandboxes --version <version> --namespace cma -f my-values.yaml
```

Swapping `install` for `template` and keeping every other argument renders the chart instead of installing it. The namespace must exist beforehand.